A custom remote MCP server is an internet-hosted Model Context Protocol server that a developer builds themselves instead of using one from a third party. Its purpose is to integrate Claude with proprietary tools and services. As with any remote MCP server, it exposes tools, prompts and resources that Claude can use, and it is connected to Claude by adding its URL as a Custom Connector in the Connectors settings.